A support tool that sorts incoming tickets may need every Claude reply to be JSON with the same fields, such as a category and a summary. The Claude API feature for shaping the reply itself is called JSON outputs, one of the two structured outputs features. When the application calls `messages.create()` directly, it adds this to the request:

```
output_config: {format: {...}}
```

That path, `output_config.format`, is the canonical parameter at the API level. Schema conformance holds for responses that finish normally. Claude Fable and Claude Mythos models cannot use the feature inside a CMEK organization, so leave the parameter out there.